Someone working through an operational procedure needs three things at each step: precisely what to do, what should happen, and how to respond when it does not work. The runbook template in Anthropic's Operations plugin covers these with the exact command, action or instruction, then a line labeled "Expected result", then a line labeled "If it fails". Each step is numbered and named. This is the format of the Procedure section produced by the plugin's `/runbook` skill.